**Lifecycle bridging in the Zoom Contact Center iOS SDK**

Lifecycle bridging is the forwarding of iOS app delegate callbacks to the Zoom Contact Center SDK. The iOS SDK lifecycle reference in the partner-built Zoom plugin, in Anthropic's `knowledge-work-plugins` repository, names four callbacks and the SDK method that each one maps to. The third SDK method appears there as `appDidEnterBackgroud`, without the "n" of "Background".

```
applicationDidBecomeActive    -> appDidBecomeActive
applicationWillResignActive   -> appWillResignActive
applicationDidEnterBackground -> appDidEnterBackgroud
applicationWillTerminate      -> appWillTerminate
```